Working out how far a prompt edit reaches into the Claude API's prompt cache starts with knowing what sits in front of what. The conversation is at the back, the system prompt is ahead of it, and the tool list is ahead of both. A change invalidates every cache breakpoint at or after its own position, so appending a new turn leaves earlier cached content intact while swapping a tool does not. This sequence is the render order, written `tools` -> `system` -> `messages`.